**Which values reach the `anthropic-beta` header**

The value `efs-2026-10-01` goes out in the `anthropic-beta` header every time the Anthropic Terraform provider lists External Storage, so it does not need to be written into the configuration. The provider-level `betas` are sent alongside it. When a configuration needs further header values for this listing, it supplies them as a list of strings in the optional `betas` argument of the `anthropic_beta_external_storages` data source.